A hyphen or an underscore tells apart the two places for one beta value. The hyphenated `anthropic-beta` is a header, used on Vertex AI and on Claude in Amazon Bedrock. The underscored `anthropic_beta` is a body field, used with Bedrock InvokeModel:

```json
{ "anthropic_beta": ["thinking-binding-controls-2026-08-01"] }
```

The name stays identical on both clouds, and it enables the thinking block-binding controls, `thinking.block_binding` and `input_transformations`.